A data archivist has Claude rename and sort hundreds of files in a Claude tab task and is tired of confirming each step. She has heard that a colleague at another company can bypass the confirmations, yet her app shows no such choice. Both companies use Claude Desktop on third-party (3P), the deployment mode that sends inference through a provider the organization configures.

The mode she means is **Skip all approvals**, and two conditions decide whether a task in the Claude tab offers it. The app must be Claude Desktop 20.3155.0 or later, and an administrator must set `skipApprovalsEnabled` to `true`. Since that setting is the administrator's, the archivist's next steps are to confirm her version and ask IT whether they will enable it.